No API key is required to have Claude look up published charts, explorers and articles from Our World in Data, or to pull the underlying data and metadata, when the work is done through the matching Claude marketplace plugin. That plugin, named Our World in Data and listed at claude.com/marketplace/plugins/our-world-in-data, states this condition directly in its description.